**I removed the `instructions` line from a Claude Tag channel in Terraform, thinking it would just stop being managed. Now the text is gone. Can I get it back?**

Not from Claude Tag: a cleared value can't be recovered, so you need to declare the text again from your own copy. The channel now inherits that setting.

The Anthropic Terraform provider reads an omission as "clear this" for five settings on channel and workspace resources: `enabled`, `instructions`, `model`, `environment_id` and `guest_policy`. A direct request to the Claude Tag API (beta, Claude Enterprise only) works differently and leaves an omitted setting unchanged. The `settings` argument is required, and its empty form clears all five:

```hcl
settings = {}
```